**Why one call arrives authenticated, one anonymous, and one never**

A data analyst asks Claude in a Slack channel to contact three services. The warehouse call works, a second host receives the request with no login attached, and a third is unreachable.

All three results are normal for Claude Tag in an Anthropic-hosted environment. Agent Proxy, the network layer between the session sandbox and external hosts, checks each outbound request against admin rules. GitHub API requests and git operations are the exception, since they use a separate proxy. The outcomes are:

| Match | Result |
| :- | :- |
| Rule match | The credential is attached at the boundary and the request proceeds |
| Allowlist only (an allowed domain or the environment's network access setting) | The request is sent without credentials |
| No match | The request is blocked and the host is unreachable |

The warehouse matched a rule, the second host was only allowlisted, and the third matched nothing.